A busy Claude Enterprise project can appear to cost almost nothing when most of its usage is covered by seats, because seat-covered usage is not counted. Totals can also differ from the invoice: the discount has been applied, but credits have not yet been subtracted, and a month that has already closed may still be revised. These rules describe the amounts in Spend by tag, found under Organization settings > Spend > Usage.